**Account and organization codes of `fast_mode_disabled_reason`**

In the TypeScript Agent SDK, `fast_mode_disabled_reason` on `SDKResultMessage` (Claude Code v2.1.219 or later) names the check that blocked fast mode. Four of its codes concern the account or organization:

| Code | Meaning |
| - | - |
| `free` | The account lacks the paid subscription or usage credits that fast mode requires |
| `preference` | The organization has disabled fast mode |
| `extra_usage_disabled` | Usage credits are turned off for the account |
| `model_not_allowed` | The fast mode model isn't in the organization's `availableModels` allowlist, or the provider refused fast mode for the session's model |